**Worked example: assessments for a solid tumor trial in the clinical-trial-protocol skill**

Suppose a protocol concerns a drug for a solid tumor, its primary endpoint is measured by imaging, and it requires both an electrocardiogram (ECG) and cardiac assessments. The clinical-trial-protocol skill in Anthropic's life-sciences GitHub repository directs Claude as follows.

*Choosing instruments.* The skill's example instruments are picked to suit the indication. Its imaging criteria for solid tumors are RECIST v1.1, whereas Lugano is listed for lymphoma. A secondary endpoint could draw on EQ-5D-5L, EORTC QLQ-C30 or SF-36 for quality of life, Karnofsky, ECOG or the Barthel Index for function, or MMSE or MoCA for cognition.

*Writing Section 8.1, Efficacy Assessments.* The primary endpoint's entry gives the measurement procedure; the instrument's name, range and clinically meaningful difference; a validation reference if it is a validated scale; and timing per the Schedule of Activities. It names the assessor from among a trained investigator, blinded assessor, central reader or participant self-report, then covers standardization and data collection through source documents and electronic Case Report Form (eCRF) entry. Every secondary endpoint, of which there are 2-5, gets similar detail.

*Writing Section 8.2, Safety and Other Assessments.* The imaging entry states modality, anatomical coverage, contrast use, slice thickness, central review if applicable, and PACS storage in DICOM format. It names the assessment criteria from RECIST v1.1, modified RECIST or WHO criteria. The ECG is 12-lead, with Fridericia or Bazett named as the corrected QT (QTc) formula and a prolongation threshold defined, for example QTc >480 ms or an increase >60 ms from baseline. An echocardiogram or MUGA scan measures left ventricular ejection fraction (LVEF), and the protocol sets an LVEF decline threshold for dose modification or discontinuation.